**Q: If my header-generating script breaks mid-session, what does Claude Code send? Old headers, or nothing?**

That depends on why Claude Code ran the `customHeadersHelper` command (the setting that generates extra HTTP headers, v2.1.341 or later).

If the failure happens on a routine rerun, after the five-minute cache period or the interval you set with `CLAUDE_CODE_CUSTOM_HEADERS_HELPER_TTL_MS`, requests keep using the previous headers.

If it happens on the first run, or on a rerun triggered by an expiring JSON Web Token (JWT) or by a `401` or `403` response, requests still go out, but without your command's headers. In that case, run `/status` in Claude Code to see the error.